A reviewer on a campsite-reservation team sees a migration checklist trimmed by two rules: skip calls that use the team's own key, and skip calls that succeeded yesterday. Neither rule is safe for a Claude Managed Agents (beta) `limited` cloud sandbox. The list of Claude API calls to move out has two categories, and both apply even to calls that still work:

- each call that uses another organization's key
- each call documented as failing with a key from any organization

The second category ignores who owns the key. The team's own key doesn't exempt such a call, and neither does a key from a trusted organization, one whose credentials you have allowed to work in your sandboxes. A recent success proves little, because before December 14, 2026, the Claude API accepts many calls that are documented as failing from limited sandboxes.